The `url` source type points a `document` block in the Claude Messages API at a hosted PDF. The `source` object holds `type` set to `url` and a `url` field containing the address. Enabling citations on the same block lets Claude cite the PDF's text. In Python, the block is written this way:

```python
{
    "type": "document",
    "source": {
        "type": "url",
        "url": "https://assets.anthropic.com/m/1cd9d098ac3e6467/original/Claude-3-Model-Card-October-Addendum.pdf",
    },
    "citations": {"enabled": True},
}
```